**Counting stream events first, then displaying them (Claude API, C#)**

*For a quick diagnostic I loop over my Claude stream once to count the events, then loop again to print the text. It's the same variable both times, so that's one API call, right?*

No, that is two calls. In the Claude API C# SDK, the stream returned by `client.Messages.CreateStreaming(parameters)` is not a stored result. Every pass over it sends a new request, so your second loop reads a separate response from the one you counted. Do both jobs in a single pass:

```csharp
var count = 0;
await foreach (RawMessageStreamEvent streamEvent in client.Messages.CreateStreaming(parameters))
{
    count++;
    if (streamEvent.TryPickContentBlockDelta(out var delta) &&
        delta.Delta.TryPickText(out var text))
    {
        Console.Write(text.Text);
    }
}
```

Here `client` is the SDK client and `parameters` is your `MessageCreateParams` request object.